A command hook or a local MCP server configured in Claude Code can have the same access to your computer that you do. The same is true of mods, LSP servers and monitors from plugins, the command behind your status line, and an `apiKeyHelper` script. These configured programs are among the things that can run outside Bash sandboxing, the Claude Code feature that restricts where Claude's shell commands write files and which hosts they reach.